**Do the setup file's resources need editing to add a reader?**

No. Adding a colleague to an Enterprise Frontier Safeguards (EFS, beta) bucket in Amazon S3 leaves everything that the setup file created exactly as it is. What needs care is scope. Only five prefixes may be opened to your team: `transcripts/`, `review-cases/`, `review-responses/`, `review-summaries/`, and `review-notices/`. Every other prefix stays without an S3 grant. You put these limited permissions in the IAM policies of your own users.